An `advisor_redacted_result` block is what a client gets from the advisor tool, which is in beta, whenever Claude Fable 5.2 is the executor, the model that consults the advisor. Its advice is encrypted, so the client can't read the text. This holds for both advisors that a Claude Fable 5.2 executor accepts:

```text
claude-fable-5-2
claude-mythos-5-2
```

A Claude Opus 4.8 executor could pair with a plaintext advisor such as Claude Opus 4.8. Code carried over from that setup must stop depending on the advice text.